**Adding text to another mod's model request without losing its caching**

Suppose one Claude Code mod wants to attach a note to requests that other mods send through `$.model.complete`. If it rewrites the start of the text, Claude Code sends the request without breakpoints and nothing is cached. Putting the addition at the end leaves the caller's cache breakpoints in place. The change is made by copying the event, giving the copy a new `prompt` or `system`, and handing it on from a `model.complete` hook:

```javascript
next({ ...e, prompt: e.prompt + NOTE })
```

Here `e` is the event and `NOTE` holds the added text.